`~~chat` is the placeholder for the Chat category in the marketing plugin of Anthropic's repository anthropics/knowledge-work-plugins. Like the plugin's other placeholders, it stands for whatever tool the user connects in its category. Slack is the included MCP server for Chat, and Microsoft Teams is listed as another option. Any MCP server in the Chat category works with the plugin.